After a merger, a moving company has three chores on its connections to Claude: point one at a new crew-scheduling server, get rid of another that nobody uses, and keep a Helm deployment that has no room for extra clients rolling out properly.

Each chore has a matching action for a Claude Enterprise MCP tunnel.

- **The new server:** a new route or setting is deployed by applying a change to the install.
- **The unused connection:** a tunnel that you retire should be removed.
- **The full deployment:** if a Helm install must run at the tunnel client limit, change its rollout strategy.

For the Helm work, commands use `values.yaml` and the name `mcp-tunnel` unless a step says otherwise, and an install with another install name uses that name. Docker Compose commands run in the install's deployment directory.